`-listen 127.0.0.1:8123` is an example of the flag that `cma-server-admin login` needs when an identity provider requires the port in the redirect URI. For terminal login to a self-hosted Claude Managed Agents server with such a provider, the administrator registers a URI with a fixed port, here `http://127.0.0.1:8123/callback`, and developers add the flag that matches it. The `login` command has further flags, which it lists when run with `-h`:

```bash
./cma-server-admin login -h
```